A travel coordinator spent several messages of back-and-forth getting Claude to compare hotel options in the browser just the way he likes. On another day, a single carefully written request worked on the first try. He has been copying both into a notes app so that he can reuse them.

The classic side panel of Claude in Chrome, the extension for paid plan users on Chrome, can store each as a shortcut, meaning a saved workflow he can repeat. For the workflow completed across several chats, he clicks "Convert to task" in the conversation header, which saves it as a repeatable shortcut. For the single well-crafted prompt that he already sent, he hovers over it in the chat to reveal an icon that saves it directly as a shortcut.

Both methods belong to the classic side panel.